**Q: Traffic has outgrown what our Claude API account allows. Do we have to redesign the product around the caps, or can they be raised?**

They can be raised: an organization whose Claude API limits are too low for its workload can request higher limits. Start by identifying which one is in the way. Rate limits cap requests and tokens per minute and are listed at `https://platform.claude.com/spending/rate-limits` in the Claude Console. The spend limit caps monthly cost and is listed at `https://platform.claude.com/spending/spend-limits`. Then follow "Requesting higher limits," a topic covered by the Rate limits page at `https://platform.claude.com/docs/en/api/rate-limits`. The limits you have now stay enforced in the meantime, so keep traffic within them.